**Q: I'm staring at an empty box for my Claude Cowork global instructions. What am I supposed to write in there?**

Global instructions are the brief Claude references in every Cowork session, and three topics belong in them. Start with who you are and what you do. Next, explain your shorthand and acronyms, so that Claude doesn't have to ask what "the QBR deck" means. Finish with how you like output delivered: format, length, tone and the like. An opening might read:

> I'm a [role] at [company], working on [main 1–2 streams of work]. Here are some common [acronyms/shorthand] you need to know. I want updates and briefs concise — lead with the recommendation, keep background to one paragraph.

Fill in the brackets and save.